Adding `--no-browser` to `ant beta:sessions connect --web` removes one step from the default behavior. Normally this command of Anthropic's `ant` CLI prints the URL of the Console's viewer for a Claude Managed Agents session and also opens the browser. With the flag, the URL is still printed, but nothing is launched. In both cases the local server keeps serving until Ctrl+C is pressed.

```sh
ant beta:sessions connect sesn_011CZkZAtmR3yMPDzynEDxu7 --web --no-browser
```